**Do vaults come back oldest first?**

*So I made a new vault and went hunting for it on the last page of the listing, figuring the Claude API would sort oldest to newest. Did I look in the wrong place?*

You looked at the wrong end. The beta List Vaults endpoint (`GET /v1/vaults`) orders the vaults in its `data` array newest first, so recent vaults sit at the top and older ones follow.

To find the new one, request the first page by leaving out the `page` query parameter, then read the start of `data`. The endpoint's three query parameters are `include_archived`, `limit` and `page`, and none of them controls sort order. Archived vaults are skipped unless `include_archived` is `true`.